**Q: Some of our repos are reviewed through their GitHub organization. Where can I see what review level Code Review uses for them?**

Check the Repositories table in Code Review settings. Claude Code 2.1.334 (December 1, 2026) improved that table so that it showed the review level for repositories reviewed through their GitHub organization. The same release made a second change to it: the table opened to repositories you add. So for a repository that gets its reviews by way of its GitHub organization, the Repositories table in Code Review settings is where the review level appeared as of that release.